"No Audio" is the table that the Zoom plugin's Meeting SDK troubleshooting guide devotes to sound problems. If a user can't hear, audio may not be connected, and the solution is to join audio. If a user is muted, the guide says to check the mute state. If there is an echo, the possible cause is a lack of echo cancellation, and the suggested fix is to use headphones.